For a prospect mailing, a portfolio manager at an SEC-registered firm wants to showcase her three best stock picks and the strategy's upside. A colleague asks where the losing picks went. Prohibitions four through seven of Rule 206(4)-1(a), the Marketing Rule's general prohibitions, address this, as listed in the SEC compliance checklist of Anthropic's Claude for Financial Advisors plugin (rules as of July 2026). The fourth flags discussing potential benefits without fair and balanced treatment of material risks or limitations. The fifth flags references to specific investment advice that are not fair and balanced, and the checklist's example is cherry-picked winners. The sixth flags including or excluding performance results, or presenting time periods, in a way that is not fair and balanced. The seventh covers content that is otherwise materially misleading. Her draft touches the fourth and fifth.